A database administrator is planning capacity for next quarter. His team intends to encrypt several more fields in a MongoDB Atlas collection, and he needs an idea of what that will do to storage and memory before he commits to numbers.

The `mongodb-qe-size-estimation` skill in the MongoDB Atlas (Managed MCP) plugin for Claude addresses that question, under one condition. It estimates the storage and memory impact of encrypting fields in collections that have Queryable Encryption (QE) enabled. Its description carries an explicit warning: do not use it for collections that use Client-Side Field Level Encryption (CSFLE).

His first step, then, is to check which approach the collection uses. If Queryable Encryption is enabled, the skill applies and covers both storage and memory. If the collection uses CSFLE, `mongodb-qe-size-estimation` is the wrong tool for the estimate.